# Walkthrough: a PAC script's path into the Claude Desktop on 3P sandbox

On macOS and Windows, the sandboxed shell (the isolated environment where a task's commands execute) treats a PAC (proxy auto-configuration) script differently from the device around it. Consider a Windows laptop whose user proxy settings hold a PAC address and whose VPN has just changed.

**Start.** As the sandbox starts, the app downloads the shell's own copy of the script from that address. The network returns a sign-in page, which is not a PAC script, so the download counts as failed.

**No copy yet.** An early `pip` command connects directly. Had the OS settings also named a proxy server, the command would have gone through it. Had the shell already held a script from the same address, the failure would have left that script in place.

**Recovery.** For the address in the OS settings, the app keeps trying for about a minute, then tries again as new commands start. One attempt succeeds, and commands launched after that point use the script. Nobody restarts the app.

**Evaluation.** The script picks a proxy by client subnet using `myIpAddress()`. Inside the sandbox that call yields the sandbox's internal address, so the shell's answer can differ from the laptop's. A PAC script pinned from managed configuration behaves the same way.

**Name lookup.** The chosen proxy is called `proxy-server`. When that dotless name fails to resolve alone, the sandbox looks it up under the device's DNS search domains. A dotted name like `proxy.example.com` would be looked up only as written.